**Files API and citations: upload once, reference by ID**

The Files API lets a document be uploaded a single time and then used in many Claude citation requests. The upload returns an `id`, and each later request passes that value as `file_id` in the `source` of a `document` block. Both plain text and PDF documents can be referenced this way. In Python, the block looks like this:

```python
{
    "type": "document",
    "source": {"type": "file", "file_id": file_id},
    "title": "Document Title",
    "citations": {"enabled": True},
}
```